**What a timed-out keep-alive request costs**

A timed-out keep-alive request fails to refresh the Claude API's 5-minute prompt cache, so the entry expires and the next turn writes it again. Anthropic saw this in one Claude Sonnet 5.5 session with 6-minute pauses, where 2 of 39 keep-alive requests timed out. The session wrote 214,000 tokens to the cache, compared with 80,000 to 85,000 in the two other runs, and cost 38% more than that run's 1-hour cache session.